**Q: Can `execution_identity` come back null on `anthropic_beta_bedrock_agent`?**

It can, in a single case. This read-only attribute of the Anthropic Terraform provider's data source holds the IAM role that a session of a Managed Agents agent on Amazon Bedrock can take when its create-session request names no role. It is null only for an agent that was stored with no role, and no request can create an agent in that state. For any other agent the field has a value, with the role's ARN at `execution_identity.aws_role.role_arn`.